The `sql-queries` skill is part of the Data Analyst plugin in Anthropic's GitHub repository anthropics/knowledge-work-plugins, stored at `data/skills/sql-queries/SKILL.md`. Besides dialect references and common SQL patterns, it gives Claude a checklist headed "Error Handling and Debugging" for use when a query fails. The checklist has six items, in this order: syntax errors, column not found, type mismatches, division by zero, ambiguous columns, and GROUP BY errors. Each item pairs one kind of failure with a check or a fix.